**Q: Loaded a plugin in the Agent SDK. Do I have to call its skills myself, or does Claude pick them up?**

Both routes work. A skill is a capability that Claude invokes autonomously when it is relevant, so once the plugin is loaded into a Claude Agent SDK session you don't have to trigger anything. When you want a particular skill to run, invoke it directly in the form `/plugin-name:skill-name`. Note the two parts: the plugin's name, a colon, then the skill's name. For a skill called `greet` in a plugin called `my-plugin`, the TypeScript Agent SDK call looks like this:

```typescript
import { query } from "@anthropic-ai/claude-agent-sdk";

for await (const message of query({
  prompt: "/my-plugin:greet",
  options: { plugins: [{ type: "local", path: "./my-plugin" }] }
})) {
  if (message.type === "assistant") {
    console.log(message.message.content);
  }
}
```